To connect an AWS account, Google Cloud project, or Azure subscription to your organization, you say which account it is, give Anthropic access for verification, and then verify that access. Other admins see the account as not linked until the verifying step succeeds. This sequence of identifying, granting verification access, and verifying is called linking a cloud account, and Claude Platform admins carry it out in the Verification Portal.